**Q: What does policy-monitor actually read when it looks for decisions? Plenty of ours get made in Slack threads or over email.**

Those informal decisions are out of its view. The `policy-monitor` skill in the privacy-legal plugin of Anthropic's claude-for-legal repository does not read email or Slack. When it hunts for decisions that the privacy policy hasn't caught up with, it reads only structured outputs saved to the configured folder, such as privacy impact assessments (PIAs), data processing agreement (DPA) reviews and triage results. A practice that was agreed in a chat thread and never recorded in a saved output will not appear in the sweep.